**Rolling out a different advising model**

A team running Claude Sonnet 5.6 agents decides to try another advising model. The safe rollout applies the change to new conversations and leaves ongoing ones as they are. Altering `tools` in an ongoing Claude API conversation invalidates its existing thinking blocks, and on Claude Sonnet 5.6 that request returns a 400 unless it and all later requests set `thinking.block_binding.prefix_mismatch_behavior` to `"drop_block"` (beta `thinking-binding-controls-2026-08-01`). The same reasoning governs the rest of the beta advisor tool's definition: choose `caching` one time, and remove the advisor only when starting fresh.